**Q: I drafted a long, nicely formatted policy explanation for when our gateway blocks a message in Claude Desktop on 3P. Will users see the whole thing?**

Only if it is short enough, and it appears as plain text. When your LLM gateway refuses a message with a `400` that has `dlp_request_denied` in `error.details.error_code`, the Claude and Code tabs show a **Blocked by your organization’s policy** card. The card displays the text from `error.message` as plain text, and it cuts off a message that runs too long, so keep yours under 1,000 characters. A brief example that fits is `Account numbers can't be sent to Claude. Questions? Write to data-protection@example.com.`